Claude Fable 5.2's thinking blocks, which hold the model's reasoning, can't be read by Claude Fable 5.1. The direction of a model switch on the Claude API therefore matters. Moving a conversation from Claude Fable 5.1 to Claude Fable 5.2 preserves its reasoning, while moving back drops whatever reasoning Claude Fable 5.2 contributed, and no error is raised.